**The `settings` object in the Update Slack Channel response**

`settings` in the example response of Update Slack Channel, the beta Claude API endpoint for a Slack channel's Claude Tag configuration, contains six fields: `enabled`, `environment_id`, `guest_policy`, `instructions`, `model` and `reply_mode`. Two of them, `guest_policy` and `reply_mode`, are objects with a `type` key.

```json
"settings": {
  "enabled": true,
  "environment_id": "environment_id",
  "guest_policy": {
    "type": "allow"
  },
  "instructions": "instructions",
  "model": "model",
  "reply_mode": {
    "type": "automatic"
  }
}
```